**How Radoslav Dimitrov became sole Lead**

One Lead stepped down on 2026-07-30 and stayed on at the level of WG Member (Working Group Member), which left a single person in the Lead role. The person who stepped down was Tadas Antanavicius of PulseMCP (@tadasant), and the sole Lead from that date was Radoslav Dimitrov of Stacklok (@rdimitrov). The group in question was the MCP Registry Working Group, responsible for the official Model Context Protocol (MCP) Registry.